**Q: ATS connected. What does `/draft-offer` do with it?**

Two things. When an ATS (applicant tracking system) connector is connected, the `/draft-offer` skill in Anthropic's HR plugin tells Claude to pull candidate details from the application and to update the offer status in the pipeline. The skill writes this connector as the placeholder `~~ATS`. Both steps are conditional on the connection; the command, which drafts an offer letter for a new hire, also works standalone from details you supply. Comp band data, headcount approval and benefits details are tied to a different connector, `~~HRIS`. The skill is part of the `human-resources` plugin in the `anthropics/knowledge-work-plugins` repository.